**Code review: an on-call runbook for an MCP tunnel in Kubernetes**

The draft below is for a Claude Enterprise MCP tunnel named `mcp-tunnel` and synced by Argo CD, which follows the Helm instructions wherever it has none of its own. A research preview tunnel needs release 3.0.0 or later for these comments to apply.

```bash
# A. Sync failed at setup: clean up, then sync
kubectl delete job,sa,role,rolebinding,netpol -n mcp-tunnel \
  --field-selector metadata.name=mcp-tunnel-setup

# B. Renew the server certificate
kubectl -n mcp-tunnel create job renew-now --from=cronjob/mcp-tunnel-cert-renew

# C. Tunnel at capacity: TODO
```

**Comment on A.** The delete command is right, but it comes too early, because it removes the setup Job's log along with the Job. Run `kubectl -n mcp-tunnel logs job/mcp-tunnel-setup` first and correct the error that it shows. Please also add two notes. An object that stays after the delete needs its `argocd.argoproj.io/hook-finalizer` finalizer removed, and `kubectl edit` works for that. A new sync that fails immediately with the first sync's message calls for one more sync.

**Comment on B.** State that this step is for installs where the setup component issues the certificate. It also never checks the result or removes the Job. Append these lines:

```bash
kubectl -n mcp-tunnel wait --for=condition=complete job/renew-now --timeout=120s
kubectl -n mcp-tunnel logs job/renew-now
kubectl -n mcp-tunnel delete job renew-now
```

**Comment on C.** Tell the on-call engineer to stop a tunnel client that isn't needed and to stay below the tunnel maximum. Lowering `gateway.replicaCount` and applying the change is the Helm way to make room. If we have to run at the limit, the rollout strategy needs to change.